**We have a bunch of workspaces on Claude Platform on AWS. How do I let all of them share one KMS key, or only a few of them?**

The key policy's conditions decide which workspaces can use a customer-managed encryption key (CMEK). To open it to every workspace in the AWS account, delete the `StringEquals` entry and keep `ArnLike`:

```json
"Condition": {
  "ArnLike": {
    "aws:SourceArn": "arn:aws:aws-external-anthropic:*:<AWS_ACCOUNT_ID>:workspace/*"
  }
}
```

To limit encryption and decryption to chosen workspaces, as Anthropic's sample policy does, keep `ArnLike` and list each workspace's compartment ID (shown on the Claude Console's Data retention page) in the `StringEquals` entry of the encrypt/decrypt statement:

```json
"StringEquals": {
  "kms:EncryptionContext:anthropic:compartment_uuid": ["<COMPARTMENT_UUID_1>", "<COMPARTMENT_UUID_2>"]
}
```